A restaurant chain's assistant queries a reservations database that occasionally locks up. When the query fails, the backend currently sends nothing, and the script Claude wrote is left waiting.

With programmatic tool calling on the Claude API, where Claude's code calls your tools from a code execution container (version `code_execution_20260120` or later), a failed tool can still answer. Write the failure as text in the `content` of the `tool_result` block, using the ID of the call that failed:

```json
{
  "type": "tool_result",
  "tool_use_id": "toolu_abc123",
  "content": "Error: Query timeout - table lock exceeded 30 seconds"
}
```

The running code receives this error message and can handle it. Replying also beats silence, because a call left unanswered for about 4 minutes raises a `TimeoutError` inside the code.